`classification.isFinancial` and `classification.confidence` control an early exit in the Finance Email Tracker, the sample listener in the UI State and Components Specification of the email-agent demo (anthropics/claude-agent-sdk-demos). The `classification` object is the AI agent's structured answer about the email. If `isFinancial` is false, or `confidence` is under 0.7, the TypeScript handler returns `executed: false` with a `reason` that includes the confidence value. The return happens before any UI state is written or any label is added.

```typescript
if (!classification.isFinancial || classification.confidence < 0.7) {
  return {
    executed: false,
    reason: `Not a financial email (confidence: ${classification.confidence})`
  };
}
```